**When the plan edit has to be rewritten**

Claude's planning text, the plan that guides test case generation in the Claude Cookbook's synthetic test data notebook (Python), may not be worded identically from one user's run to another's. That matters because the notebook edits the plan by matching an exact phrase and substituting a new one. Print your plan, check whether the phrase appears, and adjust the search string if it does not. The edit in question is a `replace` call on the `planning_text` string:

```python
print(planning_text)
planning_text = planning_text.replace(
    "each with a question and answer format",
    "each with a question and answer format and associated number.",
)
```